Responses come back into a Claude Managed Agents (beta) sandbox unredacted, and that is the path by which a stored secret can still leak. If a host returns the credential it received, as a header-echoing endpoint does, the agent can see it, so only trusted hosts should be allowed. Short of that, sandbox code cannot read the secret even when the agent has been prompt-injected, because the value is attached after the request leaves. This boundary is provided by vaults, Anthropic's managed credential store.